cURL and other raw HTTP clients reach the Claude API by sending JSON straight to `https://api.anthropic.com/v1/messages`, with no SDK between the caller and the endpoint. This approach fits two cases: the developer needs raw HTTP requests, or the project is written in a language for which Anthropic offers no official SDK. The caller sets the headers and writes the body directly.

```bash
curl https://api.anthropic.com/v1/messages \
  -H "Content-Type: application/json" \
  -H "x-api-key: $ANTHROPIC_API_KEY" \
  -H "anthropic-version: 2026-10-21" \
  -d '{"model":"claude-opus-5-6","max_tokens":16000,"messages":[{"role":"user","content":"Name three rivers in Europe."}]}'
```